# Queue contract: handing a paused Claude turn to another worker

In this job system, one worker sends a Claude API request with Resumable Messages enabled (beta, header `resumption-2026-10-08`), and a different worker may continue the turn. The handoff message carries the original request, the response blocks and the resumption token, which is the value that lets a later request resume the turn. Producers and consumers agree to these terms.

1. **The token is optional.** A stop doesn't always bring one. A compaction request never does, a short response might not, and other conditions can prevent it too. The API also withholds it when the resuming request wouldn't fit in the request size limit or the context window.

2. **The token field is unbounded.** A token gets larger as the incomplete block gets larger, so it must not travel in a size-limited header or sit in a size-limited column. It also counts toward the request size limit, which on a cloud platform is that platform's own limit.

3. **Each message has a deadline.** The producer records when the response arrived. The token expires 24 hours after that response, or after only 5 minutes if it is an `available_on_other_model` token.

4. **The consumer shares the producer's identity.** Only the organization and workspace that received the token can use it. On Amazon Bedrock (`bedrock-mantle` and `bedrock-runtime`), the AWS account fills that role. An `available_on_other_model` token is bound to the platform as well.

5. **Serialization preserves order.** The keys in `tools` and `output_config` must leave the queue in the order in which they entered it. A JSON library or database that reorders them can cause `resumption_request_changed`.